PowerPoint, Excel, Word and PDF files each have ready-made support from Anthropic on Claude Platform, in the form of packages that Claude draws on automatically whenever a task makes them relevant. A team can also write its own package of instructions, metadata and optional scripts and upload it to its workspace. Anthropic's packages are the pre-built Agent Skills, the team's own are Custom Skills, and both belong to the feature called Agent Skills.